Printing a complete Claude API response as JSON text and printing just one of its fields are separate jobs in the Anthropic Go SDK. For a single property that the response struct already defines, go to that property's entry under `JSON` and call `Raw()`. For the full response in one string, call `RawJSON()` on the struct itself. Assuming `message` came from `client.Messages.New()`:

```go
fmt.Println(message.JSON.ID.Raw()) // one defined property
fmt.Println(message.RawJSON())     // the whole response
```